**"Workspace settings updated." in CMEK setup**

**Workspace settings updated.** is the message that the Claude Console shows after a customer-managed encryption key (CMEK) is attached to a Claude Platform workspace. To get there, pick the workspace in the dropdown at the top of the Data retention page, choose the key under **Encryption key**, and click **Save**. Tick the box confirming you've read the CMEK documentation, then click **Confirm**. This attachment is irreversible. When the key takes effect, Anthropic's calls to it show up in your cloud provider's audit log.